**What is a "leaf", and at what point does an Access Transparency event become one?**

*New to Merkle trees, so plain terms please.*

A leaf is one entry in the log. In the Access Transparency transparency log (beta), it is a deterministic serialization of an event's documented fields, so the same field values produce the same bytes. The order of operations is fixed. When an event becomes eligible to appear on your Activity Feed, Anthropic first appends it to your organization's log as a leaf, and only after that serves it on the feed through the Compliance API. One consequence is that an entry can briefly show up in the log before its event shows up on the feed. That short gap is expected and is not a discrepancy.